Twelve invented exclusion and denial codes, running from EXCL-01 (intentional acts) to EXCL-12 (misrepresentation / fraud), appear in a table that pairs every code with a policy form reference and notes. Just before that table come rules for calculating payouts: when a vehicle counts as a total loss, how replacement cost differs from actual cash value, and how supplements, subrogation, salvage, towing and diminished value are handled. All of it is sample data from the fictional Acme Insurance auto claims manual, stored as `cost_optimization/assets/policy_manual.md` in Anthropic's claude-cookbooks GitHub repository.